The `/sign_out` endpoint for Claude Enterprise members (`POST /v1/organizations/users/{user_id}/sign_out`, Admin API, beta) closes a person's sign-in sessions, but it is not a complete cutoff. Six kinds of access outlive the request: API keys, OAuth tokens for the person's other organizations, OAuth tokens issued to the account rather than to an organization, Claude Code cloud sessions, routines that run on a schedule or on GitHub events, and computers linked to Cowork.